Someone who wants pet supplies, a gift, flowers, skincare, clothes, electronics or something from a supermarket can simply say so to Claude in everyday language. These are the example categories named on the Claude marketplace page for the Glovo plugin, which tells users to "Just ask in your own words for what you need" when using Glovo in Claude.